A journalist at a trade magazine, Owen, copies news articles into Claude by hand because it doesn't appear to look anything up online. His newsroom's administrator wants to confirm whether that ability is off for the organization.

The Claude Compliance API gives the current state. The administrator calls `GET /v1/compliance/organizations/{organization_id}/settings` and finds `web_search_enabled` in the `settings` array. This boolean reports whether Claude can search the web in chat and Cowork, and it corresponds to the admin setting "Web search".

Its scope stops there: the setting does not apply to Claude Code, so it tells the magazine's web developers nothing about that tool. The value is the enforced state after all policies are applied. Limits from a member's role are not reflected, so a true value describes the organization rather than Owen's individual access.